**A paused workflow run is an open run**

A paused workflow run in Claude Managed Agents (beta) is an execution of an agent-written workflow that has halted without ending, for example because the session reached its budget. The API treats it as open, so an update to the session's `agent` returns 400 with `"workflow_run_open"`. Left alone in that state, the run ends only when its lifetime passes. The lifetime continues to elapse during the pause, which means the run can end with `timeout_error` and never resume.